For a 3D-printing shop, the missing piece is the function that does the work. Its Python webhook handler already fires when the model-repair agent begins a run, but nothing yet claims the job or executes tools on the shop's workstation.

That piece is the drain loop of a Claude Managed Agents self-hosted sandbox: a poller claims queued work items, and a worker services each one.

```python
async def drain() -> None:
    async for work in client.beta.environments.work.poller(
        environment_id=environment_id,
        environment_key=environment_key,
        block_ms=None,
        reclaim_older_than_ms=2000,
        drain=True,
        auto_stop=False,
    ):
        await client.beta.environments.work.worker(workdir="/workspace").handle_item(
            work_id=work.id,
            environment_id=environment_id,
            session_id=work.data.id,
            environment_key=environment_key,
            work_secret=work.secret,
        )
```

The loop polls without blocking and ends when the queue is empty. `reclaim_older_than_ms` re-claims items leased to a dead worker, and `auto_stop` is `False` because `handle_item` force-stops the item. Never drop `work_secret`, or sessions with memory stores fail at claim time. Launch `drain()` in the background instead of awaiting it in the handler.